**Which folder supplies settings to a background session**

The folder a session runs in is where Claude Code looks for settings when that session is a background session. If you keep project-specific Bash sandbox entries in `.claude/settings.local.json` and a background session is not using them, check whether the file sits in the folder the session is running in. Entries there may also be ignored, for example when managed settings set `allowUnsandboxedCommands` to `false`.